# Forecasting spend and capacity for a Claude Opus 5.5 workload on Claude Fable 5.2

Suppose a Messages API job on the Claude API consumes 10 million input tokens and 2 million output tokens a day, with no caching. Holding those counts fixed gives a first estimate in USD:

| Setup | Input / output per million | Daily cost |
|---|---|---|
| Claude Opus 5.5 | $4 / $20 | $80 |
| Claude Fable 5.2 | $8 / $40 | $160 |
| Claude Fable 5.2, fast mode | $16 / $80 | $320 |

Three things decide whether the estimate holds.

**Effort.** The job never sets `effort`, so it runs at `medium` on Claude Opus 5.5 and would run at `high` on Claude Fable 5.2. Fixed token counts are therefore a weak assumption. Choose `effort` explicitly, redo the effort sweep on your own evals, and take new cost and latency baselines. Review carried-over system prompts, skills and instructions as part of that work.

**Fast mode.** The third row matters only if requests keep `speed: "fast"`, which is correct only on a platform or hosting option that lists fast mode for the model. There, baseline against fast mode prices. Everywhere else, and in Claude Managed Agents, the setting comes out. Claude in Microsoft Foundry is the exception: omit `speed` and call a `claude-fable-5-2-fast` deployment.

**Throughput and access.** Headroom on `claude-opus-5-5` says little about `claude-fable-5-2`, which has its own rate limit with lower token limits at every tier; check it before production traffic moves. Ahead of all this, an organization with a legacy zero data retention (Legacy ZDR) arrangement turns on 30-day retention for the workspace or confirms eligibility with its Anthropic account team.